**Q: I moved over from the Zoom Video SDK, where I just grabbed the raw streams. Can my Linux meeting bot subscribe to audio the same way, straight after joining?**

No. The `meeting-sdk/linux` skill in the Zoom plugin, a partner-built skill in Anthropic's knowledge-work-plugins GitHub repository, points out this exact difference. The Zoom Video SDK gives direct raw data access, but the Zoom Meeting SDK for Linux needs explicit permission first. Your bot has to call `StartRawRecording()` on the meeting's recording controller, and only after that call can it subscribe to raw audio or video. Raw data here means the PCM audio and YUV420 video frames that the bot captures itself.